**Q: Peec AI plugin for Claude: how many tools, and what are they called?**

Eight. The Peec AI plugin's page in the Claude marketplace shows these tool names:

- `list_projects`
- `list_brands`
- `list_prompts`
- `list_topics`
- `list_tags`
- `get_brand_report`
- `get_domain_report`
- `get_url_report`

Peec AI is described in its listing as a plugin for monitoring and analyzing a brand's visibility across AI search engines, including visibility, sentiment and share of voice compared to competitors. The eight names above are the full set of tools that the marketplace page gives for the plugin.